After a rebrand, a furniture retailer has stopped using one of its old names. Oskar, the developer on cleanup duty, finds a leftover domain entry in the organization's Claude setup and wants his TypeScript script to remove it.

Removing a domain from a Claude Tag bundle is the job of the beta `delete` method in the Anthropic TypeScript SDK. A bundle is an organization-level Claude Tag resource, and domains are nested under it. Oskar passes the ID of the domain first, not the ID of the bundle:

```ts
const deleted = await client.beta.organization.claudeTag.bundles.domains.delete(
  domainID,
  { ...params },
);
```

Here `client` is the SDK client and `params` stands for the request parameters. The call issues DELETE /v1/organizations/claude_tag/bundles/{bundle_id}/domains/{domain_id}. Its return type is `BetaClaudeTagDeletedBundleDomain`, which differs from the `BetaClaudeTagBundleDomain` that `create`, `retrieve` and `update` return.